Two projects landed on Daniel's desk at an events company. One is a back-office job that needs no approval from any individual user; the other is a tool that works in Zoom for each event host personally. He has to pick a sign-in method for each.

The OAuth environment variables reference in the partner-built Zoom plugin, part of Anthropic's knowledge-work-plugins repository, gives two short rules. Use Server-to-Server (S2S) OAuth where user consent is not required. Use the Authorization Code flow when acting on behalf of a Zoom user.

By those rules, Daniel's back-office job takes S2S OAuth, for which the reference requires `ZOOM_ACCOUNT_ID`. The host tool takes the Authorization Code flow, and as user-level OAuth it requires `ZOOM_REDIRECT_URI`, the authorization code callback.